**Lecture notes: which side moves next, the Claude API or your program?**

One way to organize a Claude API integration is to ask, for each event in a conversation, whether the server deals with it or hands it to the client.

*Handled on the server, once requested.* Two beta features belong here. The first is compaction, meant for conversations whose context grows large. When input tokens hit the compaction trigger (150K unless changed from the default), the API summarizes earlier context automatically. It runs on Fable / Mythos 5/5.1/5.2, Opus 4.6+ and Sonnet 4.6+. The second is the refusal fallback. With the `fallbacks` parameter set on a request, for instance one to Claude Fable 5.2, a policy decline leads the API to run the same request again on the fallback model within that call, so the client writes no retry. That parameter is rejected by the Batches API, unavailable on Amazon Bedrock, Vertex AI and Microsoft Foundry, and not listed for Claude Platform on AWS.

*Handed to the client.* Other events arrive as a value of the response's `stop_reason` field, and the program must act:

- `tool_use`: Claude wants to call a tool. The program executes it and continues.
- `pause_turn`: the model paused, as happens in agentic flows. The program resumes the turn.
- `max_tokens`: the output reached the `max_tokens` limit. The developer raises the limit or switches to streaming.
- `schema_enforcement_failed`: the output never conformed to the developer's schema. The program's job here is to refrain: it drops the output and runs none of the tools.

*A shared case.* Compaction leaves one duty with the client. The summarizing is server-side, but the returned `compaction` block has to be passed back on subsequent requests.